Typed answers, plus documents that the user points at or pastes in, are all that may feed the setup interview of the Regulatory Counsel Plugin. Personal memory is off limits for filling in answers ahead of time, and that includes `~/CLAUDE.md` and `~/user.md` in the user's home directory. This restriction is an instruction to Claude in the `cold-start-interview` skill of the `regulatory-legal` plugin, published in the anthropics/claude-for-legal repository.